A developer on a board game rules assistant, built on the Claude API, wants a morning digest with one sentence for each time an Anthropic employee looked at the app's prompts or responses: who, why, when, what and where. She expected to stitch several lookups together.

One record holds it all. With Access Transparency enabled (it is available to eligible customers), each human view of covered content writes an activity to the Compliance API Activity Feed, with `type` equal to the string `"anthropic_access"`. On top of the standard Activity fields, it carries:

- Who: `actor` and `accessor_department`
- Why: `reason_code`
- When: `accessed_at`
- What: `resource_details`
- Where: `organization_id`, `organization_uuid`, `workspace_id` and `workspace_uuid`

Her digest keeps only entries whose `type` matches and fills the sentence from these fields. For "who", it prints the team name, because individual employees aren't identified.